The WordPress plugin's listing in the Claude marketplace suggests three prompts as ways to start. They are "Help me create a website for my business.", "Turn my idea into a blog or portfolio website." and "Help me improve my existing WordPress site." The first two ask for a new site, while the third concerns a site the user already runs.